Reviewing a Claude Cowork draft goes more smoothly when you know which parts deserve attention first, and appending "flag anything you're not confident about" to your request gives you that starting point. If you also want the draft to sound and look like your own work, place an example you like in the working folder, the folder Claude reads from, so Claude matches that structure and voice.